The thinking summary, which a Claude API request turns on with `thinking: { type: "adaptive", display: "summarized" }`, is delivered late in a stream from Claude Opus 5.6 or Claude Sonnet 5.6. On these two models it arrives only when the thinking block it belongs to has finished. Code that reads `thinking_delta` events in the TypeScript SDK should not expect the summary text while that block is still in progress.